The values `interactive` and `managed` in a role's permission list are authentication-method actions. The resource kinds that carry them may instead carry the scope action `grant` or a tool-access action, `use` or `always_allow`, which makes five possible `action` values. In the `anthropic_beta_rbac_role_permissions` data source of the Anthropic Terraform provider (public beta), this set belongs to grants on the `all_connectors` and `connector` resources.